**Happy path works. What should the negative tests look like for workload authorization grants, and where do I see the refusal?**

On self-hosted Claude Managed Agents (grants are in beta), run two refusal sessions that ask for an MCP tool, then look up their session IDs in your servers' logs.

- **Unknown agent:** use an agent the authorization server doesn't know, keeping the same MCP server entry and vault. The log must show a `cause` of `grant_refused` and an `answer` of `invalid_grant`.
- **Forbidden scope:** use the allowed agent with a test vault whose credential adds only an existing scope this agent can't have. Expect `grant_refused` with `invalid_scope`.

If the scope test doesn't log that, it passes only when the administrator confirms they issued the token without that scope.